**Q: Our engineers disagree about how much of the agent stack to own. Which ways of building does the Claude commerce agent repository cover?**

Anthropic's commerce agent repository comes with reference implementations for building each agent, consumer or merchant, on Claude's frameworks. There are three, and they differ in what the team controls.

The Messages API gives direct model access for full control over the agent loop. The Claude Agent SDK provides the same agent loop and tools that power Claude Code, in Python or TypeScript, and is aimed at teams that want to build the harness themselves. Claude Managed Agents is a composable suite of APIs for building production agents without managing infrastructure.